**"Fast mode is not available on this provider"**

This message appears when a Claude Code user runs `/fast` while connected through Amazon Bedrock, Microsoft Foundry, or Claude Platform on AWS, none of which support the faster, higher-priced configuration. A supported provider is one of the feature's requirements. The routes that qualify are a Claude subscription plan using usage credits, the Anthropic Console API, and Google Cloud subject to conditions of its own. On those three, and once the other requirements are met, fast mode can be turned on.